**A colleague left a rating and a comment through Feedback in the Claude Console. I assumed our own key encrypts that, and that I could flip a toggle in Settings to stop it. Where's the toggle?**

There isn't one, and the first assumption is also wrong. On Claude Platform, Claude Console feedback means the ratings and comments that members choose to send with the **Feedback** option. It is encrypted with Anthropic's key, not with your customer-managed encryption key (CMEK).

Some features that store data under Anthropic's key can be turned off in **Settings**, but no setting turns off feedback. Sending it is each member's choice, so let your members know which key encrypts what they submit.